The new `issuer` in split metadata, the Claude Enterprise method that edits OAuth documents for an MCP tunnel, is the tunnel hostname of the authorization server's route. Up to two changes prepare for it. If the authorization server puts `issuer` in its tokens, make the MCP server accept both the old and the new value. If the redirect after sign-in carries an `iss` value (RFC 9207), make it match the new `issuer` exactly. Claude refuses the sign-in when it doesn't.